A marketing agency's staff treated old conversations as an archive, returning to year-old drafts and the artifacts made in them. Their administrator was about to roll out a desktop update across a third-party deployment of Claude Desktop that had retention periods configured.

Claude Desktop v6.28899.2 (2026-11-19) changed `chatSessionRetentionDays` and `coworkSessionRetentionDays`, the retention periods for chats and Cowork tasks. Soon after updating, the app could permanently delete idle chats, with their artifacts, and Cowork tasks that older versions had kept.

To keep them, the administrator had to act before updating: set all three retention periods to 3650 days, in the configuration that sets them. Timing mattered because the deletion was permanent and could come soon after the update, so the setting change had to go out first.